# Pull request: move the meeting-notes service from Claude Sonnet 4 to Claude Sonnet 5.6

## Summary

This change updates our Messages API requests so that `claude-sonnet-5-6` accepts them.

## Sampling fields deleted

The service sent `temperature` and `top_k`. Claude Sonnet 5.6 gives a 400 error whenever the body contains `temperature`, `top_p` or `top_k`, and default values are no exception. API versions earlier than `2026-10-21` are looser: they reject only a non-default value, or `temperature` sent alongside `top_p`. I deleted the fields and described the desired style in the prompt. Services on Claude Sonnet 4.6, Sonnet 4.5 or Haiku 4.5 need the same cleanup.

## Prefills replaced

A prefill is a final assistant message that we write for the model to continue. Claude Sonnet 5.6 rejects it with a 400 error, which affects code from Claude Sonnet 4.5, Sonnet 4 and Haiku 4.5:

```text
This model does not support assistant message prefill. The conversation must end with a user message.
```

| Old prefill's purpose | Replacement |
|---|---|
| Force JSON action items | Structured outputs, with schema keywords and response handling updated |
| Classify the meeting type | A tool with an enum field |
| Skip the introductory sentence | A system prompt request for a direct answer |
| Recall the attendee list | A reminder in the user turn |
| Prevent needless refusals | Clear user-message instructions, which usually suffice |
| Resume long notes | User text: "Your previous response was interrupted and ended with `[previous_response]`. Continue from where you left off." |

## Nullable due dates

Many action items have no deadline in the transcript. If the schema demands a value that the text lacks, Claude Sonnet 5.6 can make one up or miss the schema, and a prompt line asking for `null` doesn't solve that. The field now permits it:

```json
"due_date": { "anyOf": [{ "type": "string" }, { "type": "null" }] }
```